**Who owns a Claude Tag routine**

Routines in Claude Tag belong to the channel. A routine is recurring work that Claude runs on a schedule, and each one posts its results in its channel for everyone there to see. Control is shared in the same way: anyone in the channel can list the routines or change them, not only the person who sent the message that set one up.